**If summaries are delayed on Claude Opus 5.6, is the whole stream buffered?**

*We run an agent UI and I'm worried that progress updates and the answer will also arrive late in one lump.*

Only the summary waits. On Claude Opus 5.6 and Claude Sonnet 5.6, the summary of a `thinking` block is held until the reasoning in that block ends. Everything else in the response streams as usual.

That includes progress updates. A thinking block holds either reasoning or one progress update, and the delay doesn't hold the updates back. Your UI can keep rendering progress updates and the answer text as their events come in. The part to plan for is the pause with no text before a summary when you stream with `display: "summarized"`.